**Questions and answers for teams deploying Claude Code 2.1.233 and 2.1.234**

*Can spend be attributed to individual users behind the apps gateway?*
A proxy behind the gateway can do so when `forward_user_identity` is enabled. Claude Code 2.1.233 added this opt-in setting on Anthropic upstreams, and it sends the signed-in user's identity as headers.

*What changed in gateway error messages?*
In 2.1.233, 400/413 errors from Vertex, Foundry and Claude Platform on AWS upstreams started to carry the upstream's own message. The change fixed an auto-compact bug on the apps gateway.

*What does this stderr line mean in print mode?*

```
[claude-code:unrecognized_model]
```

Since 2.1.233, print mode writes it when a request goes out for a model ID that Claude Code doesn't recognize. Mapping the ID with `modelOverrides` silences the line.

*How can broken skill files be found?*
As of 2.1.233, `claude plugin validate` checks a bare `.claude/skills` directory and reports SKILL.md files whose frontmatter fails to parse.

*Where did "Default teammate model" go?*
Version 2.1.234 removed it from `/config`. An agent-team teammate runs on the leader's model unless the spawn names one.

*What is Claude told about the account email?*
Starting with 2.1.234, Claude Code instructs Claude to use the email only to identify the user. Claude is told not to send it to unrelated services unless the user asks.

*Which file accesses reject Windows NT-namespace paths?*
Remote file reads, session restore, CLAUDE.md includes, workflow scripts and file uploads have rejected `\??\` paths since 2.1.234, which hardened the remaining pre-approval file accesses against the NTLM credential-leak vector.